An engineer at a logistics company has to write the rollout plan for letting a shipment-tracking assistant call the Claude API with its Azure identity. Some components run on Functions and others on VMs, and she wonders whether each needs its own procedure.

Workload Identity Federation (WIF) with Microsoft Entra ID follows the same four steps on every Azure platform:

1. **Register the token audience.** Create one app registration in the Entra tenant to represent the Claude API audience.
2. **Set up the platform identity.** Functions and VMs both use a managed identity.
3. **Configure Anthropic.** Register the tenant's Entra issuer, create a service account, and write a federation rule that matches the token's claims.
4. **Exchange at runtime.** The workload trades its Entra-issued token at `POST /v1/oauth/token` for an Anthropic access token and calls Claude.

Her plan needs step 1 only once, since all workloads in the tenant request tokens for that registration.